Enterprise Frontier Safeguards (EFS), Anthropic's beta Zero Data Retention offering, covers Messages API requests made in a workspace configured for EFS, whichever model they call. Its coverage stops at data that Claude Platform features store for their own use, even when the feature is used within a Messages API request. Examples of uncovered data are code execution containers, Files API uploads, Batch API results, and Claude Managed Agents sessions.